**I'd like to learn from Anthropic's courses without leaving my chat with Claude. Is there a way to do that?**

Yes. The Claude Academy connector, listed in the claude.com marketplace, lets you search, read, and work through courses and tutorials from Claude Academy, Anthropic's free learning site at academy.claude.com, while staying inside Claude. Once it is added, you ask Claude in ordinary language. You might ask it to find a course on a particular topic, to list what Claude Academy offers for a given product such as Claude Code, or to walk you through a tutorial. The marketplace listing describes it as a way to "Search, read, and work through Claude Academy courses and tutorials."